**I passed `dream.id` as the `memory_store_id` when creating a Claude Managed Agents session. That seems wrong. Which ID do I use in Python?**

Use the ID of the output store, not the dream's own ID. A dream (the research preview job that rebuilds an agent's memory) lists its new store in `outputs`. Once `status` is `completed`, pick the entry whose `type` is `memory_store` and pass its `memory_store_id` in the session's `resources`:

```python
output_store_id = next(
    output.memory_store_id for output in dream.outputs if output.type == "memory_store"
)

session = client.beta.sessions.create(
    agent=agent_id,
    environment_id=environment_id,
    resources=[
        {"type": "memory_store", "memory_store_id": output_store_id},
    ],
)
```

Here `agent_id` and `environment_id` are your existing agent and environment. Check the status first, because a `failed` or `canceled` dream leaves only partial contents in that store.